# Pull request: drop the text after tool results and replace the blind retry

**Background.** Our Python client for the Claude Messages API (`claude-opus-5-6`) sometimes receives `stop_reason: "end_turn"` on a response of exactly 2–3 tokens with no content. This typically happens when Claude determines that the assistant turn is already complete, particularly after tool results.

**Change 1: message structure.** We used to follow each `tool_result` with `{"type": "text", "text": "Here's the result"}`. User text after every tool result sets a pattern, and Claude follows it by ending its turn. The pair of messages now looks like this:

```python
{"role": "assistant", "content": [
    {"type": "tool_use", "id": "toolu_123", "name": "calculator",
     "input": {"operation": "add", "a": 1234, "b": 5678}}
]},
{"role": "user", "content": [
    {"type": "tool_result", "tool_use_id": "toolu_123", "content": "6912"}
]},
```

**Change 2: retry removed.** The old code sent the empty response back with nothing added. That can't help, because Claude has determined that it's finished and stays finished.

**Change 3: last-resort prompt.** If a response is still empty, we add a new user message:

```python
if response.stop_reason == "end_turn" and not response.content:
    messages.append({"role": "user", "content": "Please continue"})
    response = client.messages.create(
        model="claude-opus-5-6", max_tokens=1024, messages=messages
    )
```

**Rationale.** The changes match Anthropic's three best practices for empty responses: no text blocks immediately after tool results, no retrying without modification, and continuation prompts only when the other fixes fail.

**Note for reviewers.** This client has no async tools. If we add them, change 3 must not fire while a tool call is still running; the async tools procedure for empty responses applies in that situation.